An Android app might embed Zoom through the Meeting SDK, or it might rely only on the REST `join_url`, and a developer should confirm it is the embed path before anything else. Web, React Native and Electron are wrapper platforms, which call for additional runtime and bridge checks. These points belong to the integration surface check that opens the Meeting SDK Android 5-Minute Preflight Runbook in the partner-built Zoom plugin for Claude.